An internal analytics chatbot keeps one tuned system prompt and one tool list for each Claude model it routes to. None of them ever changes, so the developer assumes there is nothing that could count as an edit. Yet conversations that cross models show `system_rerendered` or `tool_set_changed`.

Under preserved thinking on the Claude API, the prefix check compares the conversation before a replayed `thinking` block with what its signature recorded. When one model prefix-checks blocks that another model produced, a different prompt or tool set is a break, even if each version is fixed.

The fix is to send identical `system` and `tools` to both models wherever one checks the other's blocks. Diffing request pairs is unreliable for this setup: with per-model prompts, a diff can flag a pair the API accepts and pass one it rejects, so confirm against the API's actual response.